**Getting a 400 when I POST a workspace to my telemetry destination on the Claude API. Both IDs are right. The destination is set up to cover everything. What am I missing?**

A destination whose `workspaces.type` is `all` doesn't have a workspace list, so there is nothing to add to. In that case the Claude API's Add a Telemetry Destination Workspace endpoint, `POST /v1/organizations/telemetry_destinations/{destination_id}/workspaces/{workspace_id}`, returns 400 even though your IDs are valid.

That endpoint is meant for destinations that keep a list, meaning an `include` list (workspaces whose spans go to the destination) or an `exclude` list (workspaces whose spans don't). To change which workspaces your `all` destination covers, update the destination's `workspaces` instead of calling the add endpoint.